Building a slide deck from notes, an outline or a document does not have to mean making every slide by hand: Claude for PowerPoint, a sidebar in Microsoft PowerPoint, produces the first draft while leaving the template and brand styling as they are. A presenter with a crowded deck can ask it to split heavy slides, combine overlapping ones, reorder sections, shorten bullets or write speaker notes. Mismatched titles, bullet styles and layouts can be made consistent deck-wide, and it offers suggestions on the best layout or chart type for a point.